A conference organizer's C# app produces speaker-bio drafts with Claude. Its developer has just been given a service account key whose scope is the whole organization, and he assumes that dropping it into the client is all the setup required.

This kind of key needs one more piece of information. When the API key is a personal key or a service account key scoped to the organization, requests to the Claude API have to carry the workspace ID as well. It travels in a request header named `anthropic-workspace-id`.

So the developer looks up the ID of the workspace that the speaker-bio app should use and sends it in that header alongside the key. The Anthropic C# SDK has a per-request option for selecting the workspace, which lets the ID be supplied on the individual call. The same rule would hold if he tested with an organization-scoped personal key.